Vanta's remediation system goes to work when one of a customer's compliance tests fails. It uses Claude to analyze the compliance issue and determine which cloud environment the customer runs. It then produces a tailored fix, which can take the form of step-by-step instructions, code snippets, solution templates or AWS CLI commands. Vanta's Claude case study says customers can implement these outputs immediately.